An operations analyst is tidying up an old project. For one stored credential she wants to know what it's called, when it last changed, and whether someone has already retired it.

The `anthropic_beta_vault_credential` data source in the Anthropic Terraform provider (public beta) reads a credential stored in a vault and answers all three questions through its top-level read-only attributes. `display_name` is the human-readable name. `created_at` and `updated_at` are timestamps in RFC 3339 format. `archived_at` says when the credential was archived and is null if it was not archived.

```hcl
output "credential_archived_at" {
  value = data.anthropic_beta_vault_credential.old.archived_at
}
```

Three more read-only attributes complete the top level: `id`, the credential's unique identifier; `metadata`, a Map of String holding arbitrary key-value metadata attached to the credential; and `auth`, the credential's authentication configuration.